**`<button type="submit" class="claude-button">`**

`<button type="submit" class="claude-button">` is the form version of the Claude button for Claude Platform OAuth (beta) sign-in or Linked billing. It replaces the usual `<a>` element when the app's back-end route needs a form submission, such as a `POST`. The button sits inside a form whose action is that route. It holds the same logo and words as the link version, and the same styles apply.

```html
<form action="/auth/claude" method="post">
  <button type="submit" class="claude-button">
    <!-- inline logo SVG -->
    Sign in with Claude
  </button>
</form>
```